Recruiters at a translation bureau track new project managers on a board with three columns: asked to join Claude, waiting, and cancelled. Someone updates the cards by hand. A developer wants the board to drive the process itself for the bureau's Claude Enterprise (claude.ai) organization.

The Admin API covers an invitation's whole life under one path:

```
POST   /v1/organizations/invites               invite a person
GET    /v1/organizations/invites               list invites
GET    /v1/organizations/invites/{invite_id}   check one invite's status
DELETE /v1/organizations/invites/{invite_id}   withdraw the invite
```

Creating a card triggers the `POST`, which sends an invitation email. The two `GET` calls keep the waiting column accurate. Dragging a card to cancelled triggers the `DELETE`, which applies before the invitation is accepted; a person who accepts becomes a member. The Enterprise Admin API key needs `read:members` for the status checks and `write:members` for sending and withdrawing.